"Count refusals separately" is a monitoring practice for Claude Platform apps. Error rates omit classifier refusals, which are requests declined by a safety check and returned with HTTP 200. The practice has three steps: record each refusal, record each response served by a fallback model (the second model that takes over a refused request), and alert on the gap between the two totals.